**Claude replied "Something went wrong and I couldn't finish this turn. Mention me to retry." in Slack. What exactly went wrong? I want to fix the root cause.**

The message doesn't point to one cause. It's the Claude Tag catch-all for a turn that stopped mid-task with an error that matched none of the more specific messages, such as those for API rate limits, usage credits or disconnects. The cause therefore varies from case to case.

Mention `@Claude` in the same thread to retry, and it picks up where it stopped. If the same message repeats on every retry, give feedback (https://support.claude.com) from the thread where it happened.